A typical workday is covered by the usage included in a Claude seat on the Team and Enterprise plans, according to Anthropic. For teams that need more than that, an admin can turn on additional usage for a specific user at standard API rates and cap what that user may spend. The aim is flexibility for users and predictable billing for admins. Anthropic's August 20, 2025 announcement calls this option extra usage.